**One direction of growth for conversation history**

Picture a coding assistant on Claude Fable 5.2, a model with preserved thinking, whose history only ever gets longer at the bottom. It stores the `system` prompt and `tools` it assembled on the first turn and reuses that stored copy on every call. Claude's replies are replayed unaltered, with even the empty-text thinking blocks in place. News for Claude is added as a final message and never relocated or removed afterward. Claude Platform calls such an integration append-only, and the pattern keeps Claude's earlier thinking blocks valid under the prefix check.